`url_not_in_prior_context` is the error that the Claude API's web fetch tool returns for a URL that hasn't already appeared in the conversation. As a security measure, the tool accepts URLs from three places only: user messages, client-side tool results, and earlier web search or web fetch results. The same error is returned when the URL appeared only in places turned off by `url_sources`, the optional tool parameter that narrows those three.